**Prerequisites checklist for an agentic code modernization**

Step 4 of Anthropic's "How to prepare for AI-driven code modernization projects" (September 23, 2026) covers what must be in place before the run. Much of it passes through teams outside the modernization. Platform or infrastructure is involved for the host, QA or release engineering for test capacity, and security and compliance for approvals. These teams often have their own backlogs or approval processes, so the article advises opening the conversations as soon as requirements are identified, often while Steps 1 through 3 are still underway. Below, the *certificate* means the conditions every change must meet, and the *promotion policy* means the tiered review path to production.

**Environment**
- A dedicated remote host runs the workflow, with the codebase and other relevant sources reachable by Claude.
- Test capacity matches what the certificate requires.
- Anything that strengthens the certificate is available: production telemetry, a prod-parallel setup, or production data for replay.

**Codebase and CI/CD**
- A dependency map exists, grounded in build and compile logs, import analysis, or runtime traces. The code modernization plugin's `map` command is a good starting point, though more extensive upfront work may be needed depending on the size and age of the codebase.
- The treatment of dependencies or packages is planned as part of the target definition.
- A compatibility check is ready to add to CI/CD, if one is needed.
- A code-freeze policy is agreed, if the modernization happens in place.
- Active developers have a communication plan covering code freezes and new compatibility requirements.

**Teams and review**
- Other teams that depend on the codebase have agreed how they take part, such as signing off on the certificate or reviewing under the promotion policy, with reviewer time set aside.